**How to tell why an rfq-to-quote inquiry is not moving**

An inquiry in the rfq-to-quote skill (Claude for Manufacturing plugin) can stand still for different reasons, and each has its own way forward. Work through these checks.

**Check step 3 first.** A hard disqualifier stops the chain ahead of step 4, where questions would be sent. The inquiry is still open, and an estimator override is possible.

**Look at the gate decisions.** After an estimator declines at Gate 2, the bid/no-bid gate, `quote-build` blocks, and reopening is a new decision instead of a quote. After the model is declined at Gate 3, geometry-derived hours are off the table: correct and re-confirm the model, or confirm the operation list from the remaining rungs of the hours ladder, then price.

**Inspect the Fusion document.** Foreign geometry makes step 7, the design step, fail for that line. Restart Fusion when asked, since the skill never builds on such geometry.

**See what the customer sent.** Answers to only some questions are normal; the chain re-scores on those and keeps the rest open. A revised RFQ (request for quote) supersedes the first, and work resumes against it without a second run.

**Count the days of silence.** Past the interval set by `MFG_RFQ_STALE_DAYS` or the profile, or 5 business days by default per `customer-inquiry-intake`, the inquiry surfaces as stale with its provisional recommendation and open questions. Either quote it with exclusions or drop it on purpose. Declined inquiries are excluded, having been decided.

**Read "stale" correctly.** In the skill's words, "Stale is a visibility change, never a status change." Customer silence triggers no cancel, decline, close or no-bid. An RFQ left to go quiet joins the unbid book, which the chain tracks as one of its metrics.